An option that looked like it streamed parsed output, but never did, was dropped in version 1.x of the `anthropic` Python SDK. Code that really wants streaming with a structured-output type belongs on `messages.stream()`, which takes the same types as the parsing helpers. Code that had the option switched off only needs to omit it, as shown with a Pydantic class `Order`. The removed option is the `stream` argument of `messages.parse()` and `beta.messages.parse()`.

```python
# 0.x
client.messages.parse(..., output_format=Order, stream=False)

# 1.x
client.messages.parse(..., output_format=Order)
```